**What the resumption token represents**

The resumption token in Resumable Messages (Claude API, beta) stands for the incomplete block of a paused response. Since the token covers that block, the client sends the token and returns nothing from `incomplete_content`, the field that holds the unfinished output. The API replays incomplete blocks on its own. A text block that was interrupted then arrives whole, containing both the output from before the pause and the new output.